**`listed.data` and the repository resource ID (Claude Managed Agents, Ruby SDK)**

`listed.data` holds the entries returned by `client.beta.sessions.resources.list(session.id)`, which lists the resources attached to a Claude Managed Agents session. The `id` of the GitHub repository's entry is the value that `client.beta.sessions.resources.update` expects as its first argument. The Ruby lines below take the first entry, which suits a session whose first listed resource is the repository. A memory store entry in the list has no `id`.

```ruby
listed = client.beta.sessions.resources.list(session.id)
repo_resource_id = listed.data.first.id
```